At a small game studio, Aaliyah has two helper agents. One labels asset files and should answer as fast as possible. The other hunts subtle physics bugs and should think hard. She has been adding "be quick" and "think carefully" to their prompts.

The Python Agent SDK has a setting for this, `EffortLevel`, which guides thinking depth. Its five values are `"low"` (minimal thinking, fastest responses), `"medium"` (moderate thinking), `"high"` (deep reasoning), `"xhigh"` (extended reasoning) and `"max"` (maximum effort). On models that don't support `"xhigh"`, it falls back to `"high"`. She sets the level per subagent with the `effort` field of `AgentDefinition`.

```python
from claude_agent_sdk import AgentDefinition

labeler = AgentDefinition(
    description="Labels asset files",
    prompt="Label each asset file.",
    effort="low",
)
debugger = AgentDefinition(
    description="Investigates physics bugs",
    prompt="Find the cause of the bug.",
    effort="xhigh",
)
```